Claude's web search tool, which looks up real-time web content and returns cited sources, works with streaming in the Messages API. Once streaming is turned on for a request that carries the tool, the search activity shows up as events inside the same stream as Claude's text: the query, the results, and the cited answer all travel there. Expect one interruption in the flow. While the search is being carried out, the stream pauses, and events resume when the results come back.